**Python SDK: what's the call to get agent text as it's generated from a Managed Agents session?**

Pass `event_deltas` when opening the session's event stream:

```python
stream = client.beta.sessions.events.stream(
    session_id=session.id,
    event_deltas=["agent.message"],
)
```

Here `client` is your SDK client and `session` is an existing Claude Managed Agents session; the method lives under the `beta` namespace. The `event_deltas` argument takes a list and corresponds to the `event_deltas[]` query parameter of the HTTP API. It enables live previews for this one connection. With `agent.message` in the list, the stream emits an `event_start` announcing each upcoming message, then `event_delta` events carrying incremental text. The complete buffered `agent.message` follows, and it is the version to treat as final.